Winning bidders at a small auction house get an email once a clerk okays it. The Go developer already has the clerk's check at the top of the function that Claude's email tool calls, and now needs the rest: what to hand back when the mail server fails, and what to hand back when the message is sent.

In a handler for the Claude API Go SDK's tool runner (beta), the code after the approval gate does the work and has two exits:

```go
if err := sendEmail(input.To); err != nil {
    return anthropic.BetaToolResultBlockParamContentUnion{}, err
}
return anthropic.BetaToolResultBlockParamContentUnion{
    OfText: &anthropic.BetaTextBlockParam{Text: "sent to " + input.To},
}, nil
```

`sendEmail` is the auction house's own function, and `input.To` is the bidder's address. If the send fails, the handler returns an empty `anthropic.BetaToolResultBlockParamContentUnion{}` with the error. On success it fills `OfText` with a text block confirming the recipient and returns a `nil` error.